**What goes in the default branch after a resent create?**

*My handler for a resent Create a plugin call (Claude Platform Plugins API) covers success and `409 plugin_name_taken`. Does everything else need special logic because it's the second attempt?*

It doesn't. Route any other response through the handling you use for every failed upload. A `400`, `401`, `403` or `413` means that request stored nothing, so fix the cause. For a `429`, wait for the time in `retry-after` and send again. A `503` with `error_code: "registration_pending"` means the plugin was created: upload the files as a version of `details.plugin_id` instead of repeating the create. Any other `5xx`, or no response, leaves the outcome uncertain again. Each response describes one request only, which matters if SDK retries are on.